A help desk vendor categorizes old support tickets in one bulk Claude job. The developer needs to write each label back to the right ticket, including when some requests fail and produce no label.

In the Message Batches API, outputs are tied to inputs through `custom_id`, a label the developer assigns to every request and reads back on every result. An indexed ID works well, such as `custom_id=f"classify-{i}"`, where `i` is the ticket's position from `enumerate`. After the batch has ended, the Anthropic Python SDK code collects outputs in a dictionary:

```python
results = {}
for result in client.messages.batches.results(batch.id):
    if result.result.type == "succeeded":
        msg = result.result.message
        results[result.custom_id] = next(
            (b.text for b in msg.content if b.type == "text"), ""
        )
```

Only results whose `result.result.type` is `"succeeded"` are stored. Looking up `results["classify-7"]` then gives the label for the ticket at index 7, provided that request succeeded.